**Sending an SMS from Zoom Contact Center**

An integration that needs to send an SMS through Zoom Contact Center has one endpoint under the API's SMS tag, because that tag contains a single operation. The request uses the POST method on this path:

```
POST /contact_center/sms
```

Zoom's API Hub OpenAPI document, which the Zoom plugin for Claude mirrors in its Contact Center reference file, gives this operation the ID `contactCenterSMS`.